**Q: How do I see which keys and buckets a user profile has for Claude on Google's Agent Platform?**

Call the beta Claude API endpoint named "Get Google-Managed Data Controls", putting the profile's ID in the path:

```
GET /v1/user_profiles/{user_profile_id}/providers/google/data_controls
```

The response gives that user profile's encryption keys and storage buckets for Claude on Google Cloud's Agent Platform, along with the status of each region. The keys belong to the `cmek` (customer-managed encryption key) control and the buckets to the `storage` (customer-owned storage) control. Changes go through a separate operation, "Update Google-Managed Data Controls", which is a POST to the same path.